The support operations lead at a travel agency is tired of asking developers to change the website's code every time she wants to alter where chat visitors are sent. She is setting up Zoom Virtual Agent on the web and must pick between two ways of running it.

The virtual-agent skill in the Zoom partner-built plugin, part of Anthropic's knowledge-work-plugins repository, compares the two in its web reference map. According to that map, campaign mode "supports central admin routing and lower app-code churn": routing is handled centrally by administrators, and the application code changes less often. The alternative, Entry ID mode, "can increase friction and should be selective."

For her goal, campaign mode is the fit, with Entry ID mode kept for selected cases only. Zoom's campaign controls are documented at https://developers.zoom.us/docs/virtual-agent/web/campaigns/.